A developer who retrieves a Claude API telemetry destination (an organization's registered OpenTelemetry destination) gets its configuration, state and most recent delivery results, but will not find the list of workspaces that an `include` or `exclude` destination keeps. That list sits outside the destination object. Reading it takes a separate request in the beta Telemetry Destinations endpoints, the one called List Telemetry Destination Workspaces, at `GET /v1/organizations/telemetry_destinations/{destination_id}/workspaces`.